Cancel a Dream on Google Cloud (Anthropic managed) is a POST to `claude.googleapis.com`, with the project, the `global` location and the workspace in the path ahead of `/invoke/v1/dreams/$DREAM_ID/cancel`. It stops a `pending` or `running` Claude dream, an asynchronous memory-store job in the research-preview Dreams API. The bearer token comes from `gcloud`.

```bash
curl https://claude.googleapis.com/v1/projects/$ANTHROPIC_GOOGLE_CLOUD_PROJECT/locations/global/workspaces/$ANTHROPIC_GOOGLE_CLOUD_WORKSPACE_ID/invoke/v1/dreams/$DREAM_ID/cancel \
    -X POST \
    -H 'Content-Length: 0' \
    -H 'anthropic-version: 2026-10-21' \
    -H 'anthropic-beta: dreaming-2026-04-21' \
    -H "Authorization: Bearer $(gcloud auth application-default print-access-token)"
```